The Filesystems Working Group of the Model Context Protocol (MCP) treats a complete mapping of POSIX, or of any other operating system's filesystem API, as out of scope. Its charter says the group will select the filesystem semantics that fit a client-server protocol when applying them to MCP Resources. For any semantics it excludes, the group will document the rationale.